**I'm writing a wrapper for Claude Tag channel management. Which operations exist for Slack channels? I assumed updates use PATCH.**

Updates use `POST`. The Claude Tag API, in beta for Claude Enterprise organizations, has five channel endpoints under `https://api.anthropic.com/v1/organizations/claude_tag`:

| Request | Purpose |
| :- | :- |
| `GET /slack_channels` | List a workspace's channels, or find a single one |
| `POST /slack_channels` | Set up a channel |
| `GET /slack_channels/{id}` | Read a channel's settings |
| `POST /slack_channels/{id}` | Change a channel's settings |
| `DELETE /slack_channels/{id}` | Remove a channel, with no undo |

The `{id}` is the channel's Claude Tag ID, which starts with `slch_` and is returned when you set the channel up. When you change settings, send only the ones you want changed. Guard the `DELETE` call carefully, since it permanently deletes the channel's Claude Tag data.